# Glossary: terms for comparing prompt cache settings on the Claude API

**Cache entry.** The stored prefix of a request, written with either a 5-minute or a 1-hour duration and read by later requests that share that prefix.

**Paused turn.** A turn in an agent session that follows an idle gap, for example while a person reads a reply.

**Break-even share.** The share of paused turns at which the 5-minute and 1-hour durations cost the same. It is calculated per session from the context size at each turn. In Anthropic's 20-issue triage job the median was near 3%: about 3.1% on Claude Sonnet 5.5, 3.1% to 3.2% on Claude Opus 5.5 across `medium` and `high` effort, and about 3.3% on Claude Sonnet 5.

**Keep-alive request.** A small request whose only purpose is to refresh a 5-minute entry during a gap. Anthropic's cost comparisons sent these with `max_tokens: 1`. The payoff depends on the model. With 5% and 10% of turns paused, they undercut the 1-hour duration by 8% to 18% on Claude Opus 5.5, or about 10% to 15% after removing between-session noise. Claude Opus 5 showed no measurable difference, and on Claude Opus 5 and Claude Sonnet 5 the 1-hour duration is the setting to use.

**Request with `max_tokens: 0`.** A refresh that returns no output. On Claude Fable 5.1, Claude Opus 5.5, Claude Sonnet 5.5, and Claude Haiku 5.5, one sent 4 minutes after a write read the full entry without writing, and the entry was still fully readable 4 minutes later.

**Default effort.** The effort level (a setting that trades cost for intelligence) that a model uses when a request sets none. Claude Opus 5.5 uses `medium` and Claude Sonnet 5.5 uses `high`, so a comparison between them should state the level.